Tool arguments that stray from the declared schema are possible when an OpenAI SDK calls Claude through Anthropic's OpenAI SDK compatibility layer, even if the definition requested strictness. The layer honors a function's `name`, `description` and `parameters`, whether it appears under `tools` or under `functions`, which OpenAI has deprecated in favor of `tools`. Schema enforcement is available elsewhere, through structured outputs on the native Claude API. In the compatibility layer, the field that has no effect in either format is `strict`.